**When a server error cuts off a response**

A response interrupted by a server error on Vertex or Foundry started getting spaced-out retries in Claude Code 2.1.339: a wait was added between attempts, and the attempts continue as far as the retry limit. This recovery improvement, released on December 7, 2026, named two kinds of work that benefit, which are subagents and runs of `claude -p`.